**What the Admin API does and doesn't do for an EFS Google Cloud bucket**

The Admin API handles two of the four actions that set up customer-owned storage on Google Cloud Storage for Enterprise Frontier Safeguards (EFS, in beta). It registers the bucket at the start and activates it at the end. Between those calls, you download a Terraform file from the Claude Console and apply it, so the Console stays part of the process. The alternative route skips the API: download the file from the Console, apply it, and test the result.